A team running a patent search service wants to re-summarize its whole archive over a weekend. Its pipeline was costed on Claude Fable 5.1, and finance asks whether moving to Claude Fable 5.2 changes the bill.

For bulk work with no need for instant replies, the Message Batches API processes requests asynchronously at half the standard price. Its rates per MTok (million tokens) for these models are:

| Models | Batch input | Batch output |
| --- | --- | --- |
| Claude Fable 5.2, Claude Mythos 5.2 | $4 / MTok | $20 / MTok |
| Claude Fable 5.1, Mythos 5.1, Fable 5, Mythos 5 | $5 / MTok | $25 / MTok |

Claude Fable 5.2 therefore saves $1 per million input tokens and $5 per million output tokens over Fable 5.1. The three Mythos models listed have limited availability, open only to organizations verified through Anthropic's verification programs.